`q` is the parameter of a `https://claude.ai/code/new` link that supplies text for the prompt box on the new Claude Code session page in the Claude app for iOS and Android. The app also accepts the alias `prompt`, which does the same job. The value has to be URL-encoded with `%20` for spaces, and the person who opens the link finds the text in the box, ready to review and send.

```text
https://claude.ai/code/new?q=Find%20why%20the%20deploy%20failed
```